**Q: We provision Claude Enterprise through SCIM and never configured group mappings. I figured users would land on the lowest seat type. Is that what happens?**

It's the opposite. When no group mapping is configured, SCIM-provisioned users in Claude Enterprise default to the highest-available seat tier. Seat assignment for these users is automatic and follows group mappings, which link groups in your identity provider to the Enterprise organization.

If you want particular teams on particular seat types, set up and enable group mappings before syncing. After the sync, open Organization settings → Organization and access and confirm that each user ended up on the correct seat type.